A tech lead at a recruiting firm must choose how her TypeScript team will call Zoom: generate code from Zoom's published API description, or adopt Zoom's own library. She cares about how much of the API each reaches, whether it is kept current, and whether the team gets types.

The OpenAPI reference in the partner-built Zoom plugin (anthropics/knowledge-work-plugins) compares the OpenAPI specs with Zoom Rivet, Zoom's official API client library, on each point. For coverage, the specs describe about 103 endpoints, and Rivet covers the full API. For maintenance, the specs are marked deprecated (2018), and Rivet is actively maintained. For type safety, the specs require code generation before any types exist, while Rivet has built-in TypeScript. The reference also says Zoom itself recommends Rivet over the outdated specs; it installs with `npm install @zoom/rivet`.